Ferry passengers keep getting stale departure times from a timetable assistant on the Claude API, although it has a lookup tool. Early in tuning, the developer has already rephrased the same system-prompt sentence twice.

Prompt wording is one lever among several in eval hill-climbing, the loop of changing an app and rerunning a fixed eval. The analyzer subagent, which reads train-split transcripts and proposes each round's change, may suggest a different lever entirely, such as a tool description or an API parameter. This is fine especially in early rounds, since exploring where the headroom lies can be worth a round. The developer says so in the analyzer's prompt. It might then propose rewriting the lookup tool's description to state when the tool should be called, provided that the description is in scope and not on the off-limits list.